A security analyst receives a ticket from a development team that wants to launch autonomous agents on Amazon Bedrock. His first question is whether he has to design a new review process or can use the one that his group already applies to Bedrock projects.

According to Anthropic, security and compliance teams can govern agents built on Claude Managed Agents for Amazon Bedrock through their usual Bedrock reviews and policies. The service, announced in public preview, lets Bedrock customers build autonomous agents and is operated by AWS.

Three controls are included:

- Encryption at rest.
- IAM policies, the AWS rules on who may access what.
- CloudTrail, the AWS service in which activity leaves a trail.

The analyst can send the ticket through the existing Bedrock review, knowing that encryption at rest, IAM policies and CloudTrail come with the service.